Staying stateless while waiting for user input is possible for an MCP server when the client carries the server's context between two requests. Model Context Protocol proposal SEP-2322 (Multi Round-Trip Requests, created 2026-02-03) arranges this with a string that the server attaches to its incomplete response, the `InputRequiredResult`, and that the client returns when retrying the original request. Interpreting that string in any way is off limits to the client, which must handle it as an opaque blob. The field that carries it is called `requestState`.

```typescript
requestState?: string;
```